Tobias, newly responsible for his department's Microsoft 365 tenant, has a saved file named `manifest-fedstart.xml` and a request to get Claude into Word, Excel, and PowerPoint. He doesn't know which menus to click.

The file is the manifest for the Claude for Microsoft 365 add-in, in early access in Claude for Government. On the Add-ins page, he deploys it like this:

1. Sign in to the Microsoft 365 admin center for his cloud with an account that can deploy add-ins.
2. Select **Show all** in the left pane, then **Settings > Add-ins**.
3. Select **Deploy Add-in**, then **Next**.
4. Under **Deploy a custom add-in**, select **Upload custom apps**.
5. Choose to upload a manifest from the device, browse to `manifest-fedstart.xml`, and select **Upload**.
6. On **Configure add-in**, choose who gets it.
7. Select **Deploy**.